**What `redeemed` covers in fallback credit**

`redeemed` in `usage.fallback_credit.status` confirms that a retry used its token under Claude's fallback credit beta (`fallback-credit-2026-07-01`). The credit has a limit: it covers only the part that the first model, the one that refused, read from its cache. A status of `redeemed` therefore doesn't promise a retry free of cache write charges, and a successful retry on the fallback model can still be billed for cache writes.